Priya maintains a small web service and has just been handed a suggested security fix as a patch file. Before trusting it, she wants to read the exact instructions given to whoever checked that fix for new holes.

The fix came from the Claude Security plugin for Claude Code, which turns confirmed findings into suggested patch files. The instructions she wants are in the anthropics/claude-plugins-official repository, inside the plugin's directory:

```
plugins/claude-security/skills/claude-security/specs/patch-review-brief.md
```

That file is titled "The patch review's brief". It opens by telling the reviewer, "Your dispatch names this file, and it is part of your dispatch." The dispatch is the assignment the reviewer receives. Because the dispatch names the file, the brief's contents count as part of the reviewer's assignment, so Priya is reading instructions the reviewer was actually given.